**Q: Zoom Meeting SDK iOS API reference: which pages to start from?**

The iOS Reference Map in the Zoom plugin, a partner-built Claude plugin in anthropics/knowledge-work-plugins, lists seven key API entry pages:

- `annotated.md`
- `classes.md`
- `files.md`
- `hierarchy.md`
- `functions*`
- `globals*`
- `pages.md`

Five of the entries are full file names ending in `.md`, and two, `functions*` and `globals*`, are written with a trailing asterisk instead. The map gives the online address of the Zoom Meeting SDK iOS API reference as https://marketplacefront.zoom.us/sdk/meeting/ios/annotated.html. Its crawl snapshot counts `643` captured API reference pages, and these seven entries are the ones it singles out as key.